**All I did was attach a customer-managed key to a workspace on Claude Models on Google Cloud (Anthropic managed). Do I still have to enable Access Transparency by hand?**

There's nothing left to enable. With Enterprise Frontier Safeguards (EFS) or Enterprise Data Controls (in beta on Claude Platform), Access Transparency, the record of Anthropic staff viewing your data, turns on automatically. On Claude Platform and on Claude Models on Google Cloud (Anthropic managed), any one of these workspace actions is enough:

- attaching a customer-managed key
- turning on EFS
- turning off Anthropic Human Review, in which a small Anthropic team reviews what automated safety monitoring finds

It applies only to the workspace you changed, and you can't turn it off. On the Google Cloud platform, using EFS is the only way to turn off Anthropic Human Review.